A backend developer at a logistics company calls Claude through the company's AWS account to summarize shipment notes. One morning the requests start failing, and she can't tell whether to write to Anthropic, which makes the model, or to Amazon, whose service she is calling. She has a draft email to Anthropic half written.

Her setup is Claude in Amazon Bedrock, and support inquiries for Claude in Amazon Bedrock go to AWS. She has two routes: she can contact AWS Support, or she can reach out to her company's AWS account manager. Either one is the right first stop for a customer support question about Claude used through Bedrock. She sets the draft aside, describes the failing requests to AWS Support, and lets the AWS account manager know about the problem too.